**What to use instead of Claude Instant**

Suppose a Claude API project still has `claude-instant-1.1` as its model ID. Its calls fail, because Anthropic withdrew the Claude Instant family from use on November 6, 2024. The same is true of a project on `claude-instant-1.0` or `claude-instant-1.2`. One answer fits all three cases: the model that Anthropic recommends migrating to is `claude-haiku-4-5-20251001`.